**`permissionMode: dontAsk` for a Claude Code subagent**

`dontAsk` is a value of the `permissionMode` frontmatter field in a Claude Code subagent. In this mode, any call that would bring up a permission prompt is denied automatically. Two qualifications apply. A mod you have installed can still approve some of those calls, and most calls you have already allowed continue to run.

```yaml
---
name: db-reader
description: Execute read-only database queries
permissionMode: dontAsk
---
```

As with any `permissionMode` value, the main conversation's mode decides whether it is used.